**Three document sources compared in the amendment-history skill**

The amendment-history skill of the `commercial-legal` plugin, published in Anthropic's claude-for-legal repository, needs a base agreement and all its amendments in date order. It describes three ways to obtain them, two of which are labeled "coming soon".

| Source | Status | How documents are found | How they are ordered |
|---|---|---|---|
| Direct upload | Multiple files accepted in one invocation | The user provides them | Titles such as "Amendment No. 1", "Second Amendment", "Addendum A", or dates in the filename or header |
| CLM integration (input by CLM ID) | "coming soon" | Search by counterparty name or agreement title | Execution dates, which record metadata typically includes |
| Document repository (input by link) | "coming soon" | Search by counterparty name or filename, matching patterns like "Amendment", "Addendum" or "First Amendment" | File date or filename numbering |

When a user supplies no documents at all, Claude is instructed to ask for them.

For uploads, the default is to infer the order and carry on. Confirmation from the user is called for only when filenames reveal no sequence, when neither filenames nor document headers carry dates, or when two documents look like the same amendment version.

A set of general ordering rules accompanies these sources. Chronological order always comes before reading content. Execution dates in metadata are used if they exist. Failing that, Claude is to look in the document header or recitals for wording like "This Amendment, dated as of...". Amendments often cite the agreement they modify, for example "this Amendment to the Master Services Agreement dated [X]", and those references are used to confirm the chain.